An hourly job at a real estate brokerage mirrors claude.ai chats into a database. A tester renames a chat, moves another into a project, and finds that only the move reached the mirror.

Both outcomes match how the Compliance API chat list (Claude Enterprise organizations only) behaves. The incremental pattern is an organization-wide walk of `GET /v1/compliance/apps/chats` with `order_by=updated_at`. The job persists the final page's `last_id` and sends it as `after_id` on the next run.

A chat reappears ahead of that saved cursor when it receives a new message, is moved into or out of a project, or is deleted in claude.ai. Other edits, such as a rename, are not guaranteed to bring it back, so a mirrored `name` can be stale.

Because known chats return, the job should process results idempotently, keyed by chat `id`. A returning chat with `deleted_at` populated counts as deleted rather than updated.